**Where inference requests and plugin MCP connections originate**

Inference requests in Claude Desktop on 3P are sent by the engine behind each session. So is a remote MCP connection to a server bundled with a plugin, whether that plugin came from a marketplace or was added by the user. Web fetches and plugin installs come from the same place when the session is a Code session. That component is the agent, the Claude Code engine, which the Claude Desktop app runs for sessions in both the Claude tab and the Code tab.